Owen keeps a dashboard of token usage for his team's Go agent. After he turned on history summaries, some rows show zero input and zero output tokens, and he suspects a logging bug.

Those rows are compaction responses. In the Anthropic Go SDK's tool runner, with the `compact-2026-09-04` beta, `CompactBeforeNextTurn()` has the history replaced by a summary, and the resulting response is returned like any other message. Its top-level `Usage.InputTokens` and `Usage.OutputTokens` are 0. What the compaction cost is reported in `Usage.Iterations`, so that is the field Owen's dashboard should read for these rows.

He can spot such a message by its `StopReason` of `compaction`, and the summary itself sits in the first content block. The response also doesn't count towards `MaxIterations`, the runner's limit on API calls.